**Telling whether Claude Code is in fullscreen mode**

Watch the prompt while Claude is working in the Claude Code CLI. An input box that stays put at the bottom of the screen, instead of moving as output arrives, means fullscreen rendering (a research preview) is active. Memory that stays level through a very long conversation comes from the same mode, because messages that aren't visible are left out of its render tree.